**The server I want to look up in the MCP Registry is called `io.modelcontextprotocol/everything`. There's a slash in that name, so can I paste it into the URL as it is?**

No. URL path parameters in the MCP Registry REST API, such as `serverName` and `version`, must be URL-encoded. The slash becomes `%2F`, so the name is written `io.modelcontextprotocol%2Feverything`.

To list all versions of that server:

```bash
curl "https://registry.modelcontextprotocol.io/v0.1/servers/io.modelcontextprotocol%2Feverything/versions"
```

To get only its latest version, use the special version `latest`:

```bash
curl "https://registry.modelcontextprotocol.io/v0.1/servers/io.modelcontextprotocol%2Feverything/versions/latest"
```

When you request a specific version instead of `latest`, encode that value as well before placing it in the path. The MCP Registry is in preview, so breaking changes or data resets may occur before general availability.